Ibrahim's parser handles the response after his script edits a Slack channel's Claude Tag settings. It loops over the `sources` entries, treats each as a single object, and crashes on exactly one of them.

The cause is visible in the example response of the Claude API's beta Update Slack Channel endpoint, `POST /v1/organizations/claude_tag/slack_channels/{id}`. Its `sources` object has one entry per setting: `enabled`, `environment_id`, `guest_policy`, `instructions`, `model` and `reply_mode`. Five are single objects with `slack_channel_id` and `type`, but `instructions` is an array of such objects. This excerpt shows both shapes:

```json
"sources": {
  "model": {
    "slack_channel_id": "slack_channel_id",
    "type": "slack_channel"
  },
  "instructions": [
    {
      "slack_channel_id": "slack_channel_id",
      "type": "slack_channel"
    }
  ]
}
```

Ibrahim's code needs to iterate over `sources.instructions` as a list and read the other five entries directly.